An online course instructor exports quiz scores and asks what a complete description of them should include beyond a class average. Under the statistical-analysis skill in Anthropic's Data Analyst plugin, Claude is told to characterize every numeric distribution it analyzes along five lines. Shape says whether the values are normal, right-skewed, left-skewed, bimodal, uniform or heavy-tailed. Center gives the mean, the median and the gap between them. Spread is reported as the standard deviation or the interquartile range (IQR), the distance from p25 to p75. Outliers are described by how many there are and how extreme they are. Bounds asks whether the data has a natural floor, such as zero, or a natural ceiling, such as 100%. Percentage quiz scores have both of those limits.